**Choosing between a Claude account and another login for a connector**

A person adding an MCP connector in Claude may want to register or return with their Claude account, or may prefer the developer's normal login page. When the connector has Claude as a sign-in option, a beta feature, and the person is on a plan and app that offer it, that choice comes before anything else. The Claude account route is labeled **Continue with Claude**, and the normal login page sits behind **Use a different login**. Both appear in Claude's dialog box that asks **How do you want to sign in?**